RAG for projects, Claude's retrieval augmented generation mode on Pro, Max, Ultra, Team, and Enterprise plans, relies on a project knowledge search tool to find relevant information in uploaded files. Users can guide that search through the way they phrase questions. Referencing a specific document by name helps Claude focus its search, and doing so is one of the best practices for RAG-enabled projects.